Copying a working class was the quickest way for a sports-statistics developer to start a second bulk match-report job in Java. The copy got a new client call for a beta feature, while the import block at the top stayed untouched. The class names in the code look right, which hides the problem.

For Claude's Message Batches API (asynchronous bulk processing of Messages API requests), the Java SDK uses the names `BatchCreateParams` and `BatchResultsParams` in both a non-beta and a beta package. The import has to match the client path. The copied line, `import com.anthropic.models.messages.batches.BatchCreateParams;`, pairs with `client.messages().batches()`. Code that calls `client.beta().messages().batches()` needs the package with `beta` in it:

```java
import com.anthropic.models.beta.messages.batches.BatchCreateParams;
import com.anthropic.models.beta.messages.batches.BatchResultsParams;
```

The original job keeps its existing imports for as long as it stays on the non-beta path.